A chief information officer is drafting next year's staffing plan. Her security team expects to discover flaws much faster with AI models, and she has to decide where the workload will pile up once that happens.

Anthropic's answer is the checking stage. In its November 30, 2026 announcement of Claude Mythos 5.2 in AWS GovCloud (US), Anthropic argues that "Validation is the new bottleneck." Validation here is the work done by people who know their systems: verifying findings, deciding what matters most and approving each fix. That work grows as the volume of findings grows.

Anthropic advises IT leaders to plan to increase validation and remediation capacity as they speed up vulnerability discovery. For her plan, that means adding capacity to confirm and fix vulnerabilities alongside any effort to find them faster.